**I manage my shell config by hand. Can I stop the Claude Code installer from editing my PATH?**

Yes. Set the environment variable `CLAUDE_CODE_INSTALL_SKIP_PATH` to `1`, and the Claude Code installer leaves your PATH unchanged. On macOS or Linux, in Bash or Zsh, that looks like this:

```bash
export CLAUDE_CODE_INSTALL_SKIP_PATH=1
curl -fsSL https://claude.ai/install.sh | bash
```

Opting out makes PATH your job. If your shell can't find `claude` in a new terminal, add the install directory yourself: `~/.local/bin` on macOS or Linux, or `%USERPROFILE%\.local\bin` on Windows. Running `claude --version` afterward confirms that the shell finds Claude Code.